**How do I tear down the test environment after a CI run?**

*Each pipeline creates its own Claude Code self-hosted environment, and I don't want them piling up.*

Send a DELETE to the pools endpoint with the environment's ID once the run finishes, so every CI run starts clean:

```bash
curl -fsS -X DELETE -H @- \
  -H "anthropic-beta: ccr-byoc-2025-07-29" -H "anthropic-version: 2023-06-01" \
  "https://api.anthropic.com/v1/code/runners/self-hosted/pools/$ENVIRONMENT_ID" \
  <<<"Authorization: Bearer $ADMIN_TOKEN"
```

`$ADMIN_TOKEN` is a claude.ai OAuth access token for an account with an Owner role, read fresh each run. The `-H @-` option passes it via stdin, keeping it out of curl's arguments and the build log. It needs curl 7.55 or later, since older versions send the request without authorization. Self-hosted environments are in public beta on Team and Enterprise plans.